**Q: Does the Anthropic Java SDK support Academy enrollments? I looked in the version we have, 3.25.0, and couldn't find anything.**

It does, but starting one release after yours. Support for Academy enrollments was added in version 3.26.0 of the Anthropic Java SDK (anthropic-sdk-java), released on 2026-12-21, while 3.25.0 dates from 2026-12-18. Upgrade to 3.26.0 or later to work with Academy enrollments from Java.

Before you upgrade, know that 3.26.0 also removed the endpoint that deletes Admin API keys, so check whether any of your code depends on that call.